**We paused a deployment yesterday, but Terraform still shows future run times for it in the Anthropic provider's data source. Why aren't they gone, and when would the list be empty?**

A paused deployment is expected to keep those entries. In the `anthropic_beta_deployment` data source of the Anthropic Terraform provider, `schedule.cron.upcoming_runs_at` lists up to 5 timestamps of upcoming cron occurrences, and it is non-empty for both active and paused deployments. For a paused one, the timestamps reflect what the schedule would do if the deployment were unpaused. The list becomes empty once the deployment is archived, which is when `archived_at` is set. To tell paused from active, read the `status` attribute.